**Porting from the Messages API to Managed Agents. Can I paste my web tool domain filters over unchanged?**

The field names carry over, but check the contents first. Claude Managed Agents (beta) uses `allowed_domains` and `blocked_domains`, the same fields as domain filtering on the Messages API server tools, and you set them on the `web_search` and `web_fetch` entries of the agent toolset. Two limits that differ from the Messages API can catch a pasted list:

* A list holds no more than 64 domains.
* A `web_fetch` domain can't include a path, so write `example.com` in place of `example.com/*`.

A `web_search` domain may still carry a path suffix such as `example.com/blog`. Managed Agents also requires ASCII domains. Format and limit violations are rejected with a 400 `invalid_request_error`.